**I thought picking a prompt cache duration only changed the bill. Does the 1-hour option do anything for how fast Claude answers after a lull?**

It matters for speed too. In Anthropic's cache duration measurements, which inserted pauses into a 20-issue triage job on the Messages API, the turn that followed a pause kept its warm-cache latency on the 1-hour setting. Warm-cache latency means the response time of a turn whose prompt prefix is read from the cache. That result was recorded on Claude Sonnet 5 and Claude Opus 5, so treat those two as the models it is established for. If a person waits on the reply after a break, count this in favor of the 1-hour duration alongside cost.